**Four kinds of tool configuration on a Bedrock agent**

Inspecting the tools of a Managed Agents agent on Amazon Bedrock from Terraform means looking at four nested read-only attributes. They are `agent_toolset_20260401`, `custom`, `mcp_toolset` and `memory_toolset_20261030`. All four make up the schema of the `tools` list, which reports tool configurations with their defaults filled in. The list is returned by the `anthropic_beta_bedrock_agent` data source of the Anthropic Terraform provider, which is beta pre-release software.

```
tools (Attributes List): agent_toolset_20260401, custom, mcp_toolset, memory_toolset_20261030
```